**Registering, checking and changing an organization plugin**

Amara maintains her company's release pipeline, written in TypeScript. A colleague left her a half-finished module of hand-written HTTP calls for registering an add-on with the organization, looking it up and editing it later. She would rather call typed methods.

The Anthropic TypeScript SDK provides them in beta under `client.beta.organization.plugins`:

- `create({ ...params })` sends POST /v1/organizations/plugins.
- `retrieve(pluginID, { ...params })` sends GET /v1/organizations/plugins/{plugin_id}.
- `update(pluginID, { ...params })` sends POST /v1/organizations/plugins/{plugin_id}.

All three return a `BetaPlugin`, so one handler in Amara's pipeline can process any of the results. An update uses POST on the individual plugin's path, while a POST to the collection path creates a plugin.

```ts
const plugin = await client.beta.organization.plugins.update(pluginID, { ...params });
```

`client` is the SDK client, and `params` stands for the request's parameters.